`enabled` is a per-member setting inside the `configs` object of the Claude Messages API browser toolset (`browser_toolset_20260801`). It is an optional boolean or null, and it determines whether that member of the browser tool family is offered to the model. If it resolves to false, the member is left out of the schema the model is served. There is no single default for the whole toolset; each member has its own. This entry explicitly offers the `type` member:

```json
{"type": "browser_toolset_20260801", "configs": {"type": {"enabled": true}}}
```